A sourcing specialist must ask several new shops to price a machined housing after the current vendor shipped defects. Last time, every reply came back in a different layout, and one email left before her boss had seen it.

Step 4 of the `supplier-escape-to-alternate-source` chain in the Claude for Manufacturing plugin covers both troubles. The `supplier-quote-request` skill builds the alternate-source RFQ (request for quotation) package. It contains the drawing and specification at the verified current revision, the demand picture, the quality clauses, the commercial terms, and a response schedule that forces comparable bids. The response schedule is what deals with her mismatched replies. Gate 2 deals with the early email: nothing goes outbound until a person releases it, so nothing reaches a supplier unreleased. If the drawing revision in the library disagrees with the ERP, step 4 comes to a hard stop.